The ncr-writeup skill in Anthropic's Claude for Manufacturing plugin draws a line for subjective findings, meaning unmeasured observations like "the surface looks wrong." Claude is told not to convert such a finding into a measured one by inventing a number for it. What the skill does want is a question: could the characteristic be measured? Its stated reason is that "often it can and nobody did."